Two questions settle how to allow a private Model Context Protocol (MCP) server in self-hosted Claude Managed Agents. Does its name resolve to an address in `10.0.0.0/8`, `172.16.0.0/12`, or `192.168.0.0/16`? Are its DNS records under your control? Two yeses mean you can allow it by hostname. A no to either points to allowing it by IP address, provided you trust the rest of your allowed MCP servers, which are able to redirect requests there.